**I know one-to-one DMs with Claude ignore the channel switches, so I assume group DMs do too?**

That assumption doesn't hold. Claude Tag's per-scope switches leave out one-to-one DMs from members who have connected a Claude account, but the **Enable Claude Tag** switch does cover Slack group DMs. While the switch that covers a workspace is off, Claude doesn't answer in that workspace's group DMs.

A group DM also can't serve as a chosen channel when you limit Claude to specific channels. If a small team should try Claude while it's off for the rest of the workspace, give them a channel and turn on **Enable Claude Tag in this channel** on its page.